**Q: Go doesn't make explicit nulls obvious. How do I send a null `speed` on a Claude fallback entry there? Teammates on Java, Rust and Ruby want theirs too.**

A: The Go SDK sends it through extra fields on the entry:

```go
ExtraFields: map[string]any{"speed": nil}
```

Java passes an empty optional:

```java
.speed(Optional.empty())
```

Rust uses this value:

```rust
Nullable::Null
```

Ruby writes the entry as a hash:

```ruby
{model: model, speed: nil}
```

You need the null in client-side fallback, where it makes a refused fast mode request retry at standard speed. In server-side fallback, its effect follows the beta: `server-side-fallback-2026-07-01` runs the attempt at standard speed, and `server-side-fallback-2026-06-01` handles the entry as though `speed` were not set.